Priya has inherited an old PHP application that nobody has analysed. She prefers the keyboard to buttons, and she wants the progress display to appear only when she calls for it.

In the code-modernization plugin for Claude Code, that display is the live progress pane, which is early access and requires `CLAUDE_CODE_ENABLE_FUNCTION_HOOKS=1`. The command `/modernize-panel` shows or hides it from the keyboard, and it can show the pane even for a legacy tree that nothing has analysed yet. In a workspace with nothing to show, the pane says so and names the one command to type: `/code-modernization:modernize`.

To stop it from opening unprompted, Priya sets the `panel` option, in `/config` or under `pluginConfigs` in settings. The value `command` opens the pane only on request. The value `off` gives no pane and also removes the one-row bar that otherwise stands above the prompt.